**Found an ID beginning with `env_` in our app's settings. What kind of Claude Managed Agents resource is that, and how did our Ruby code get it?**

The `env_` prefix marks a Managed Agents environment ID. In Ruby, `client.beta.environments.create` returns an object, and the ID is read from it as `environment.id`:

```ruby
environment = client.beta.environments.create(
  name: "my-dev-env",
  config: {
    type: "cloud",
    networking: {type: "limited", allow_package_managers: true, allow_mcp_servers: true}
  }
)
puts environment.id # env_...
```

If your team creates environments in Ruby, that is where the value originated. It is what `client.beta.sessions.create` expects as `environment_id:`. The session's `agent:` parameter takes a separate value, which identifies an agent that already exists.